An empty **OAuth scopes (optional)** field on claude.ai's custom connector form means the default scope, `https://www.googleapis.com/auth/cloud-platform`, so leaving it blank is correct only when the self-hosted Agent Proxy's secrets file entry allows that scope. When the entry restricts requests with a `scopes` list, every scope typed into the field has to come from that list. In Claude Code's self-hosted Agent Proxy setup, this field belongs to entries with `identity: gcp_access_token`, which make the proxy create tokens as its own Google Cloud identity. The matching **Credential type** is **GCP workload identity access token**.